**Pre-launch checklist for a multi-cloud Claude Haiku 5.5 rollout**

- [ ] **Each environment sends the right model ID.** Amazon Bedrock needs `anthropic.claude-haiku-5-5`, and Amazon Bedrock (bedrock-runtime) needs `global.anthropic.claude-haiku-5-5`. The unprefixed `claude-haiku-5-5` goes to Claude Platform on AWS, Microsoft Foundry, the Claude API, and Claude Models on Google Cloud, whether Google managed or Anthropic managed.

- [ ] **Token estimates were redone.** Figures measured on Claude Haiku 4.5 run low. Claude Haiku 5.5 uses the newer tokenizer of Claude 4.7 and later models, which turns the same text into approximately 30 percent more tokens. A 50,000-token estimate becomes about 65,000.

- [ ] **Saved thinking blocks stay with their account.** A thinking block produced by Claude Haiku 5.5 is usable only in the account that generated it or in an account linked to that one.

- [ ] **Jobs that need very long replies run as batches.** Output of up to 300k tokens is a beta option on the Message Batches API and requires the `output-300k-2026-03-24` beta header. The supporting models are Claude Haiku 5.5, Claude Sonnet 4.6, Claude Sonnet 5, Claude Sonnet 5.5, Claude Opus 4.6, Claude Opus 4.7, Claude Opus 4.8, Claude Opus 5, and Claude Opus 5.5.

- [ ] **Fallback models have known thinking settings.** With adaptive thinking, the model chooses how much to think, guided by the effort parameter. It is always on for Claude Fable 5.2, Claude Opus 5.6, and Claude Sonnet 5.6. On the Claude API, effort defaults to `medium` for Claude Haiku 5.5, Claude Sonnet 5.6, and Claude Opus 5.6, but to `high` for Claude Fable 5.2.